**Letting Claude check bicycle parts stock**

A bike shop's developer wants Claude to keep consulting his inventory functions until it can answer a customer. The hand-written approach is an agent loop on the Messages API, shown here in Python, where `task` is the request, `tools` holds the tool definitions and `execute_tool` is his own function:

```python
messages = [{"role": "user", "content": task}]
while True:
    response = client.messages.create(
        model="claude-opus-5-6",
        max_tokens=1024,
        messages=messages,
        tools=tools,
    )
    messages.append({"role": "assistant", "content": response.content})
    if response.stop_reason == "end_turn":
        break
    for block in response.content:
        if block.type == "tool_use":
            result = execute_tool(block.name, block.input)
            messages.append({
                "role": "user",
                "content": [{
                    "type": "tool_result",
                    "tool_use_id": block.id,
                    "content": result,
                }],
            })
```

Each pass saves the assistant's content and stops on `"end_turn"`. Otherwise it runs every `tool_use` block and returns a `tool_result` in a user message, matched by `tool_use_id`. This is a simplified version. Claude Managed Agents (beta) replaces most such loop code.